Claude Platform on AWS leaves control of workspace access to the cloud provider's IAM. An IAM policy there can name an individual workspace and either grant or deny access to it. Because a workspace is the isolation boundary for custom Skills (the Agent Skills you upload), such policies determine who can reach the Skills held in a given workspace.